The subpoena-triage skill, included in the litigation-legal plugin of Anthropic's claude-for-legal repository, does not handle grand jury subpoenas. They lie outside its triage scope, so the skill escalates them. When Claude classifies a served subpoena as grand-jury, the instructions are to stop, flag it for escalation according to the plugin's CLAUDE.md, and not proceed with standard triage.